Tomasz has a React project with a bundler already set up, and his manager has asked him to put a Zoom meeting inside the customer portal. His first question is which package to add. For Zoom Meeting SDK Web Component View, the embeddable form of the Meeting SDK, the NPM package is `@zoom/meetingsdk`:

```bash
npm install @zoom/meetingsdk --save
```

The import does not come from the package root. It uses the `/embedded` path and brings in `ZoomMtgEmbedded`, the object that creates the meeting client:

```javascript
import ZoomMtgEmbedded from '@zoom/meetingsdk/embedded';

const client = ZoomMtgEmbedded.createClient();
```

Those two steps, as given by the Component View skill in the Zoom plugin for Claude, leave Tomasz ready to initialize the client and join a meeting.